**Q: A coworker said Claude can now "drive the browser" for you. What is that, and should I be nervous about it?**

That is Claude in Chrome, a browser extension that lets Claude read, click, and navigate websites alongside you. There are three places to launch a task: the side panel in your Chrome browser, Claude Cowork, or Claude Code.

Some caution is warranted. The extension has Claude interacting directly with websites on your behalf, and although it is enhanced with Anthropic's safety classifiers, it is still risky. Anthropic asks users to review the Help Center article "Use Claude in Chrome safely" before using it. You will also need a paid plan: Pro, Max, Ultra, Team, or Enterprise.